On her planning board, an engineer at a shipbuilding company has three separate tickets for Anthropic approvals: one for safeguards, one for data controls, and one for using certain models under the organization's existing zero-retention arrangement. The team's internal welding-procedure assistant runs on Claude Platform.

The three tickets collapse into one. On Claude Platform, the application for Enterprise Frontier Safeguards (EFS, in beta), made in Anthropic's Verification Portal, also covers Enterprise Data Controls. Because her organization already has Legacy zero data retention (Legacy ZDR), the same application covers a data retention exemption for Covered Models, the models that require data retention. The exemption does not turn Legacy ZDR on for an organization that lacks it. It also covers only organizations that are for internal use and do not have HIPAA readiness turned on.